The person listed as lead of a Model Context Protocol (MCP) community group changed jobs and stopped responding months ago. Samir, a regular participant, wants to know who has the authority to update the names attached to the group.

MCP's Core Maintainers do. SEP-1302, the proposal created 2025-08-05 that formalized Working Groups (focused on deliverables) and Interest Groups (focused on discussion), reserves to Core Maintainers the right to modify the list of Facilitators and Maintainers of any such group at any time. A Facilitator is the informal, self-nominated shepherd of a group, and a Maintainer is an official representative from the MCP steering group. The right covers both roles in both kinds of group.

Samir can raise the absence with the Core Maintainers. SEP-1302 is Final and preserved as a historical record of the accepted design.